**The non-blocking `PeekMessage()` pattern**

The `PeekMessage()` pattern is the one marked as recommended in the Windows message loop guide of the Zoom plugin for Claude. It suits Zoom Windows SDK code that must check conditions or implement timeouts. Each pass drains pending messages, measures elapsed time with `std::chrono::steady_clock`, returns false after 30 seconds in the guide's example, and sleeps 100 milliseconds to avoid CPU spinning.

```cpp
bool WaitForAuthentication() {
    auto startTime = std::chrono::steady_clock::now();
    while (!g_authenticated && !g_exit) {
        MSG msg;
        while (PeekMessage(&msg, NULL, 0, 0, PM_REMOVE)) {
            TranslateMessage(&msg);
            DispatchMessage(&msg);
        }
        auto elapsed = std::chrono::duration_cast<std::chrono::seconds>(
            std::chrono::steady_clock::now() - startTime).count();
        if (elapsed >= 30) {
            return false; // Timeout
        }
        std::this_thread::sleep_for(std::chrono::milliseconds(100));
    }
    return g_authenticated;
}
```